After the IT department rolls out stricter company-wide Claude Code settings, a build engineer finds that the release check her team keeps in the repository no longer runs. Nothing in the script changed.

If the new policy includes the setting below, that explains it:

```json
"allowManagedHooksOnly": true
```

Hooks are scripts that run before Claude acts and can allow, ask or block. As Anthropic's AI-native SDLC playbook (August 21, 2026) explains, `allowManagedHooksOnly` lets only three kinds run: managed hooks, Agent SDK hooks, and hooks from plugins that managed settings force-enable. Hooks in user, project and local settings are blocked, and that includes hooks in `.claude/settings.json`, where the playbook's own example release gate is defined.

The playbook's fix is to define the approval gate in the managed file's own `hooks` block, so it stays enforced under this setting.